Shop owners on a print-on-demand marketplace describe bulk changes in a text field, and the backend pastes their words straight into the agent's task. The developer wonders whether a sentence like "wipe the old designs" changes what the server will permit.

It can. Under the `auto` permission policy in Claude Managed Agents, the server evaluates each tool call and reads two places as the developer's intent: text in `user.message` events and the description of a `user.define_outcome` event. Text there can get a call allowed that would otherwise be denied, although some calls are rated high-risk regardless. Untrusted end-user input relayed in either place counts as intent too.

Any tool that a shop owner should not run unreviewed therefore needs `always_ask`. In the `configs` of `agent_toolset_20260401`:

```json
{ "name": "bash", "permission_policy": { "type": "always_ask" } }
```